Three kinds of paper pass through a wedding-planning service: venue brochures on public websites, quotes that couples save to their phones, and a thick vendor directory consulted in nearly every chat. The developer currently treats them all alike. The Messages API on Claude Platform accepts a PDF in a `document` content block, and that block's source can take three forms:

1. **URL**, for a PDF hosted online: the brochures.
2. **Base64-encoded data**, for a local PDF or one with no URL: the quotes.
3. **`file_id` from the Files API**, Claude Platform's upload service, for a large or repeatedly used PDF: the directory.

Before picking, the developer confirms which forms the platform offers, since that decides the options. Amazon Bedrock, for example, takes base64 only. Among the available forms, location, size and frequency of use settle the choice.